**What's `request_uri` in Claude Platform OAuth? Is it another name for my redirect URI?**

They're separate values. `redirect_uri` is an address that you registered on your app, while `request_uri` is something `auth.claude.com` hands back to you. In Claude Platform OAuth (beta), you first send the full set of authorization parameters, `redirect_uri` among them, to the pushed authorization request (PAR) endpoint, `https://auth.claude.com/v1/oauth/par`. It answers with HTTP 201 and two fields, `request_uri` and `expires_in`.

You then send the person's browser to the authorization endpoint with only your client ID and that returned value:

```text
https://auth.claude.com/oauth/authorize?client_id=YOUR_CLIENT_ID&request_uri=VALUE_FROM_PAR
```

No other parameter goes on that URL.